**Q: I heard Claude 4.7 rejects `budget_tokens`, so I searched our Go and Java services for that string and found nothing. We're safe, right?**

Not necessarily, because the extended thinking parameter is spelled differently in some Claude SDKs. In the Java and PHP SDKs, `budget_tokens` appears as `budgetTokens`. In the C# and Go SDKs, it appears as `BudgetTokens`. Search your Go code for `BudgetTokens` and your Java code for `budgetTokens`. All of these names refer to the same parameter, and Claude 4.7 and later models return a 400 error for it whichever SDK sends it. If you find it, remove it, move to adaptive thinking, and control thinking depth with effort.